An Owner or Primary Owner managing cost in Claude Enterprise on usage-based billing can act on two different things. To decide the amount that may be spent and who may spend it, including group by group, the tool is a spend limit. To influence the number of tokens a task consumes as it proceeds, including separately for each custom role, the tool is model settings.